**Q: My script calls `claude -p` with a plugin install as the prompt. Output: `/plugin isn't available in this environment`. Is my Claude Code install broken?**

Nothing in that message points to a broken install. It means `/plugin` was entered somewhere it can't run. `claude -p` puts Claude Code in non-interactive mode, and that is one such place. The Agent SDK is another example, so moving the same command into the Agent SDK gets you the same message.

`/plugin` is meant to be typed inside a running Claude Code session, where it opens an interactive panel. For your script, skip the slash command and use the shell form instead: `claude plugin install <plugin>@<marketplace>`.